**Selecting "Custom" when inviting a member to Claude Enterprise**

"Custom" is a role that can be selected when inviting a new member to a Claude Enterprise organization. Owners, Primary Owners, and custom roles with the User Management permission set to "Can manage" can choose it. After the new member joins, their access is determined by their group memberships. Because Custom includes no default permissions, a member who is in no group with an assigned custom role can't access any products.